`AmazonBedrockMantleInferenceAccess` is an AWS managed policy that allows calls to Claude in Amazon Bedrock through the bedrock-mantle endpoint. An AWS admin adds it to a permission set, which holds the policies listing what a role may do. The permission set is created in IAM Identity Center, AWS's service for signing in. The admin then assigns the set to the person who will call Claude, in the AWS account they'll call from. That assignment creates a role in the account, named after the permission set.